**Q: This is driving me up the wall. I changed a value in my Claude Code settings and checked the spelling three times, and nothing changes. I thought the settings files were the only place values could come from?**

A: They aren't the only place. Some Claude Code settings can also be set by command-line flags or environment variables, and these act as another override layer. When a setting doesn't seem to apply, the value you set is usually being overridden by another scope or by an environment variable.

Check for both. Run `/status` to see which settings sources are active among the managed, user, project and local scopes, then look for an environment variable or flag that sets the same thing. To rule out an invalid settings file, run `claude doctor` from your terminal.